While debugging an agent that reorders restaurant supplies from wholesaler websites, a developer prints the tool results sent to `claude-sonnet-5-6`. Some of them end with a description of the open tabs and others don't, and he suspects his code is dropping it at random.

The pattern is intended. He is using the beta browser toolset in Anthropic's Python SDK (the TypeScript SDK behaves the same), with his own driver subclassing `BetaAbstractBrowserToolset20260801`. What each driver member returns determines what Claude reads, because the SDK builds the `tool_result` from that return value.

A successful result ends with a `browser_state` block. The SDK builds that block from the driver's state report, the value of `_browser_state` (`browserState` in TypeScript). An error result carries no `browser_state` block. The results lacking the tab description in his log are therefore the calls that ended in an error.